**I asked Claude about the water cycle and figured I'd get a diagram, but I only got paragraphs. Is there a setting I forgot to switch on?**

No setup is needed. Claude's inline visuals, the diagrams, charts and tools that it builds inside a chat answer, appear when Claude decides that a visual would help. If you expected one and none came, ask for it in plain words. Any version of "draw this," "show me," "can I see that," or "visualize this" works, for example "show me the water cycle." Check where you are chatting, too: the feature is in beta on all plans and runs on claude.ai on the web and in the desktop apps, not yet on mobile.